Exact matching of a registered redirect URI, with leeway only for a local URI's port, is required when your login page returns a result to an app. The result is just a single-use code, delivered by a redirect that the app receives on the device. Should an HTTPS URI open in a browser, its server drops the code and redirects to an error page. The app contributes `state` and a code challenge, verifies `state` afterward, and redeems the code using its verifier. In this Sign in with Claude (beta) setup, your page is the app's OAuth server under RFC 8252.